At a small 3D-printing shop, an order assistant built on the Claude Messages API asks a slicing tool to estimate print time. Slicing takes minutes, so the backend first answers the call with `status: "running"` and sends the real estimate in a later turn. That second result is a late result: a `tool_result` that follows an earlier result of the same async tool call. One afternoon the turn carrying the estimate comes back with no reply from Claude, only an HTTP 400.

The error type is `invalid_request_error`, and its message includes `` `tool_result` blocks must come before other content ``. The Messages API returns this error when other content, such as text or an image, comes before a late result. The check happens before the API calls Claude. Most messages of this kind start with the path of the block or field at fault, which shows where to look in `messages`.